**`CLAUDE_CODE_DISABLE_UNCHECKED_ACTIONS_ERROR` in Claude Code**

`CLAUDE_CODE_DISABLE_UNCHECKED_ACTIONS_ERROR` set to `1` affects `claude -p` and Agent SDK runs that finish after auto mode couldn't check an action: the `is_error` field of the `success` result stays false. It doesn't cover every case. With text or JSON output, `claude -p` can still exit with code 1 if auto mode's safety check doesn't run for the session. Claude Code reads the variable only from the launch environment, and v2.1.337 or later is required.

```bash
export CLAUDE_CODE_DISABLE_UNCHECKED_ACTIONS_ERROR=1
```